Patrons of a city library say that its catalog-search agent feels sluggish. The developer has wrapped stopwatch code around his app's requests, which shows total time and nothing about what happens inside the agent server. The library runs self-hosted Claude Managed Agents, in which the server, database, and sandboxes are on infrastructure that it operates.

The server can produce traces and metrics, but it records neither until they're turned on. The switch is the set of standard OpenTelemetry environment variables, and the server sends the data only to the places that those variables point to. He points them at the library's own OpenTelemetry collector.

Metrics have a second route: a Prometheus endpoint can expose them. That endpoint is a separate listener, off by default, with the default address `localhost:9464`.